**URL policy, file policy, state report: absent from the computer toolset**

The URL policy, the file policy, and the state report are options of the browser toolset in the Claude Python and TypeScript SDKs, and only of that toolset. `BetaAbstractComputerToolset20260801`, the beta class for desktop control, offers none of the three. What it does accept is `configs`, `confirm`, and `tool_configs` (`toolConfigs` in TypeScript), passed exactly as on the browser class. Browser guidance on customizing drivers, handling errors, starting calls mid-stream, and running without the tool runner carries over, with some computer-specific differences.